A freelance developer is building two assistants for a marketplace client, one for shoppers and one for sellers. He asks which of them already calls a second model, and where he could plug in his own.

In Anthropic's anthropics/commerce-agents repository, a second model call is a delegate, an instance of `DelegateExtension`. The two roles differ. `MerchantAgent`, the seller-side agent, ships with one built-in delegate instance, `run_analysis`, which the commerce-merchant-operations skill covers. It also takes `extra_delegates`, which is where additional delegates are passed in. `ShoppingAgent`, the shopper-side agent, registers no delegates at all.

For his seller assistant, then, `run_analysis` is already there and his own delegate goes through `extra_delegates`. The shopper assistant starts with none. A delegate in either case cannot write, present, or call another delegate.